Priya runs the booking system for a tutoring company. When a student cancels a lesson, she wants the scheduled Zoom call removed without anyone clicking through a calendar. The meeting-automation guide in the partner-built Zoom plugin for Claude, kept in the anthropics/knowledge-work-plugins repository, handles this with an HTTP DELETE to `https://api.zoom.us/v2/meetings/{meetingId}`, authenticated by an `Authorization: Bearer {accessToken}` header.

```javascript
async function deleteMeeting(meetingId, notifyHosts = true) {
  await axios.delete(
    `https://api.zoom.us/v2/meetings/${meetingId}?schedule_for_reminder=${notifyHosts}`,
    { headers: { 'Authorization': `Bearer ${accessToken}` }}
  );
}
```

The second argument, `notifyHosts`, goes into the URL as the `schedule_for_reminder` query parameter. In this example it defaults to `true`, so calling `deleteMeeting` with only a meeting ID sends `schedule_for_reminder=true`. Priya passes `false` as the second argument when she wants the parameter set to false.